Thousands of independent files and crates can be translated at the same time, so agents need not wait on each other. The existing code already specifies what the new code should do. A test suite, which many large codebases have, gives an objective referee, and every failed compile or test run supplies the next task. Anthropic lists these properties in "How Anthropic runs large-scale code migrations with Claude Code" (July 2026) as reasons large migrations are an effective use of AI agents.